## Browser toolset safeguards (Anthropic TypeScript SDK)

`browser_toolset_20260801`, the beta browser toolset in the Anthropic TypeScript SDK, lets a model act on web pages through a driver you write. Those pages steer the model's actions, so a page can try to aim the browser at internal services, pull files off the host or trigger consequential actions. Before the driver runs against anything but a throwaway profile, put all seven safeguards in place: pass a `urlPolicy`, intercept requests in the driver, set egress rules, pass a `filePolicy` or leave `file_upload` off, gate members with `confirm`, isolate the browser, and treat page output as untrusted.